A vineyard's operations dashboard asks Claude about the same long growing handbook every twenty minutes, when fresh sensor readings arrive. The developer's workaround is a timer that fires throwaway requests in between, hoping the stored handbook stays around.

The Claude API offers a direct setting. A prompt cache entry's time-to-live (TTL) defaults to 5 minutes, but an explicit TTL on the content block keeps it for one hour: `cache_control: { type: "ephemeral", ttl: "1h" }`. In the TypeScript SDK:

```typescript
const response = await client.messages.create({
  model: "claude-opus-5-6",
  max_tokens: 16000,
  system: [
    {
      type: "text",
      text: handbook,
      cache_control: { type: "ephemeral", ttl: "1h" },
    },
  ],
  messages: [{ role: "user", content: readings }],
});
```

The readings belong in the user message, after the handbook, because any byte changed in the prefix invalidates everything following it.